A developer at a home-appliance maker has several promotions running. One should offer live chat, another video, and another a booked call back. She does not want to hard-code the contact option for each promotion.

The campaign-mode channel router scenario addresses this. It belongs to the contact-center skill of the partner-built Zoom plugin in Anthropic's knowledge-work-plugins repository, and its goal is runtime selection of chat, video, ZVA or scheduled callback per campaign in Zoom Contact Center. The flow has four steps:

1. Fetch campaigns by API key.
2. Inspect the campaign channels.
3. Build a channel-specific item with campaign mode.
4. Release any previous conflicting service before opening the new channel.

The channel is chosen from what the campaign lists when the app runs. If a customer moves from one channel to another and the earlier service conflicts, her code releases it first and only then opens the new one.